One codebase for a museum audio-guide script writer runs in three deployments: the Claude API with an API key, Claude Platform on AWS, and Claude Models on Google Cloud (Anthropic managed). The runbook has a single line for rejected logins, "replace the key," and it keeps sending the on-call engineer the wrong way.

HTTP 401 `authentication_error` means there is an issue with the credential, and what to check depends on the deployment:

- With an API key, see whether it is malformed, revoked, or expired.
- On Claude Platform on AWS, a 401 can also point to the AWS credentials or to the SigV4 signature on the request.
- On Claude Models on Google Cloud (Anthropic managed), it can mean a problem with the Google Cloud credentials.

The runbook should note one exception: a 401 message beginning `CORS requests are not allowed for this Organization` is not a credential problem.